**Q: What documents does the tax-season-organizer skill actually produce?**

A: It defines output formats for two paths. Path 1 is a quarterly estimated tax summary, and Path 2 is a 1099 prep package covering the contractors a business paid. The tax-season-organizer skill belongs to Anthropic's Small Business plugin, published in the anthropics/knowledge-work-plugins GitHub repository. One rule applies to both paths: each document opens with the not-tax-advice line in its own header. Saying it only in the chat conversation does not satisfy the format. The plugin as a whole states that it does not provide financial, tax, legal, or HR advice, and that the owner, and where appropriate a qualified professional, should review all outputs before use.